**Worked example: a first session with Google Analytics by Markifact**

Suppose a marketer has just added the Google Analytics by Markifact plugin to Claude and wants to review a website's conversions in Google Analytics 4 (GA4). The steps below match each of her needs to what the plugin's marketplace listing describes.

*Getting oriented.* She has not used the plugin before, so her first need is onboarding. The skill named `getting-started` is meant for that. It teaches how to discover and run marketing operations, how to select connections and accounts, and how to work with files.

*Looking at the numbers.* Next she wants a conversion report and a funnel report. The listing says Markifact's Google Analytics MCP pulls GA4 conversion and funnel reports, along with traffic and real-time reports. The skill for this stage is `google-analytics`, which is for working with GA4 through Markifact and names reports, funnels and real-time data among its uses.

*Checking the tracking.* If a figure looks wrong, she can ask for an audit. The listing says the MCP audits tracking, and tracking audits are also among the uses of `google-analytics`.

*Making a change.* After the audit she decides to edit a key event. That request still belongs to `google-analytics`, whose description includes changes to key events, custom dimensions and metrics, audiences and data streams. The listing also says the MCP manages key events, custom dimensions, audiences and property settings. By the listing's account, the edit does not go through immediately, because every change waits for her approval.